An office manager at a small relocation firm is asked to write down what a French property add-on for Claude contains and which server it talks to before her colleagues start using it.

The add-on is the M2Immo plugin from the Claude marketplace, and it has three parts. One is a connector named M2immoneuf, which connects to app-promoters.m2agent.co, so that is the address for her note. The other two are skills. The first, comparer-programmes-et-lieux, compares several new residences from the M2Immoneuf catalogue and puts them on a map. The second, consulter-le-catalogue, searches, compares and checks new-build homes and land in France in that catalogue. Her summary therefore reads: one connector, one address, two skills.